A performance marketer at a furniture retailer opens her laptop on Monday and finds that last week's campaign fell well short. Finding out why used to mean pulling exports from half a dozen platforms and stitching a report together by hand. Supermetrics, a European software startup whose marketing data infrastructure serves more than 200,000 businesses, offers a Claude connector for this job. She can ask Claude in plain language why the campaign underperformed, and the answer is drawn live from her ad and analytics platforms. If Claude's diagnosis points to a change, she does not need to switch tools: once she gives approval, Claude can pause the campaign or adjust it within that same conversation.